A backend engineer at a travel agency wants Claude to reason about tricky tickets first, while his parser still needs one clean label. The Python function `rag_chain_of_thought_classify` in the Claude Cookbook guide "Classification with Claude" does both on Claude Haiku 5.5 (`claude-haiku-5-5`). It keeps the retrieval-augmented (RAG) prompt, with its categories, ticket and retrieved examples, and changes the closing instructions to these:

```
First you will think step-by-step about the problem in scratchpad tags.
You should consider all the information provided and create a concrete argument for your classification.
Respond using this format:
<response>
<scratchpad>Your thoughts and analysis go here</scratchpad>
<category>The category label you chose goes here</category>
</response>
```

The scratchpad holds the reasoning and comes before the label. The `client.messages.create` call still passes `stop_sequences=["</category>"]`, so the reply ends after the label, and `text.split("<category>")[-1].strip()` on the joined text blocks extracts it.